The prerequisites for attaching a customer-managed key (CMEK) in the Claude Console cover both the person and the organization. The person must be an Organization Admin. The organization must have access to customer-managed keys, which comes through Enterprise Frontier Safeguards (EFS, in beta) or Enterprise Data Controls. One platform uses a different role: on Claude Models on Google Cloud (Anthropic managed), you need `roles/claude.admin` in place of Organization Admin. A CMEK is the key you hold for Anthropic to encrypt your data with.